**What changes between Claude Sonnet 5 and Claude Sonnet 5.6**

An engineer on a warehouse inventory assistant sees identical base prices for Claude Sonnet 5 and Claude Sonnet 5.6. He plans to swap models and tell his team that nothing else is different. Four differences belong in his notes.

| Property | Claude Sonnet 5 | Claude Sonnet 5.6 |
| :-- | :-- | :-- |
| Adaptive thinking | On by default | Always on |
| Default effort, Claude API | `high` | `medium` |
| Reliable knowledge cutoff | Jan 2026 | Oct 2026 |
| Cache read, share of base input price | 10% | 5% |

Adaptive thinking lets the model decide how much to think, and the `effort` parameter steers it. If the assistant never sets `effort`, the swap moves it from `high` to `medium`, so he should choose a level deliberately. The reliable knowledge cutoff is the date through which a model's knowledge is most extensive and reliable. Prompt caching reads cost half as much on Claude Sonnet 5.6.